**Q: What's the endpoint for editing an existing workspace through the Claude API? I tried guessing PATCH and PUT.**

It uses POST. Update Workspace belongs to the Claude API's beta organization API, and the request line is:

```
POST /v1/organizations/workspaces/{workspace_id}
```

Replace `{workspace_id}` with the ID of the Workspace you want to change. That path parameter is a string, and it is the only one in the URL. The endpoint accepts two optional headers: `anthropic-version`, a string, and `anthropic-beta`, an array of beta values. The beta header matters for at least one body field, since `inference_data_privacy` requires the value `efs-2026-10-01`. The changes themselves, such as a new `name`, go in the request body.